The competitive-brief skill in Anthropic's product-management plugin offers two tips about the stance of a competitive brief. First, be honest about competitor strengths, because dismissing competitors makes the analysis useless. Second, focus on what matters to customers instead of what matters to product teams; as the skill puts it, "Customers do not care about architecture elegance."